An Anthropic MCP tunnel, which links Claude to an MCP server in a private network, stays out of the Claude Console's agent picker until a CA (certificate authority) certificate is registered on it. Registration is also what turns its status to **Active**. The user does this by hand on the tunnel detail page under **Certificates** → **Add certificate**, either uploading `data/ca.crt` or pasting its text. This is Step 5 of `/create-docker-mcp-tunnel` in the mcp-tunnels plugin (anthropics/claude-plugins-official), which waits for the user to confirm **Active** before it continues.